Suppose you want a pane beside the Claude Code transcript, a band above the prompt, a command of your own, or an event rewritten before it continues. Each of those calls for code that Claude Code runs within its own process and that can alter turns, commands, prompts, tool calls, and the drawn interface. You write that code as JavaScript or TypeScript functions inside a plugin, and Claude Code calls the result a mod.